When Claude is active in a Slack channel only because the channel inherits that setting, the channel still counts as on for removal in the beta Claude Tag API, which is limited to Claude Enterprise organizations. The fix belongs at the channel level: switch Claude off there rather than on the workspace, then ask for the removal again. Organizations under a restricted compliance configuration like zero data retention are exempt, since the API gives them no way to turn Claude off and removes their channels regardless. For everyone else, the rejected request leaves the channel in place and comes back as `400` with the error code `slack_channel_enabled`.